The verified-event record is what a verifier of the Access Transparency transparency log (beta, Compliance API) saves for each event it has proven included. It is needed because an event read again must come back with the same index (log position) and the same leaf bytes, and an event that had an index may not lose it. A run limited to recent events re-checks only those events. Older ones get re-checked only when you verify your kept copies again.